**Q: We've tried review bots before, so I'm assuming Cosmos by Harness leaves comments and then my developers do the fixing. Is that how it goes?**

That isn't how its Claude Marketplace listing describes it. The capability is named "Review that follows through", and it has two parts. First, the listing says every pull request gets a substantive first-pass review. Second, when a reviewer comments or a check fails, an agent fixes it on the same pull request. Either trigger, a reviewer's comment or a failed check, leads to an agent making the fix, and Cosmos by Harness keeps that fix on the pull request where the issue was raised.